A bookkeeper for a dental supplier is closing the month. A customer says a paper check was mailed in, and the owner asks where a mail shipment has got to. She wants both answers without leaving her conversation with Claude.

The company uses LegalZoom Virtual Mail, a service that digitizes postal mail, and its Claude Marketplace listing, LZ Virtual Mail, lets users track shipments and available check-forwarding activity from Claude. Two of the listed tools match these questions: `get_shipment_by_mail_item` for the shipment and `get_check_deposit_by_mail_item` for the check. As the names show, each one is tied to a mail item. What she can see depends on what is available to her, because some features vary with the account, plan, verification status and the actions offered for each mail item.